**Giving a browser sign-in more time in Claude Desktop on 3P**

A credential helper script that opens a browser for sign-in is the case for a longer wait in Claude Desktop on 3P (third-party mode). With nothing configured, the app allows the script 60 seconds to finish. From version 1.8089.0, an administrator can choose any integer in the range 1–600 seconds. A value from a bootstrap server applies by default only after the user approves it, unless machine-scoped device management set that server's address. The setting is "Credential helper timeout", with the key `inferenceCredentialHelperTimeoutSec`.